**Two API calls, one tool execution, one answer**

A clothing recommendation for today depends on today's weather, which Claude has no way to know unaided. Asked through the Claude API what to wear in Austin, `claude-sonnet-5` spends its first response requesting the weather, stopping with `tool_use`. Your code runs the tool once and sends back the conditions. The second response stops with `end_turn` and advises light, breathable clothing. Those two calls, that single tool run and the final reply are the entire agent loop for the `get_weather` example, in which the tool is a hardcoded lookup.